Turning down a job applicant takes only two elements: an unambiguous no, and thanks for the time they put in. A reason is not required, and a made-up reason should never be added. The priorities for the message are ranked, with kindness first, promptness second and honesty third. This guidance on candidate declines belongs to the hiring-screener skill, one of the skills in the Small Business plugin from Anthropic, and it says the decline should carry nothing beyond those two elements.